**Workplace AI Adoption and the Question of Lasting Advantage**

The share of American employees who say they use AI on the job doubled in about two years. The September 2025 Anthropic Economic Index found that 40 percent of employees in the U.S. reported using AI at work, up from 20 percent in 2023. The figure rests on what employees reported about their own use, and it applies to the United States.

Anthropic cited this finding at the start of "Building AI agents for the enterprise," an article it published on April 30, 2026. The article introduced a guide on how leading organizations use AI agents to transform their work, and on how Anthropic's product Claude Cowork brings these capabilities to every team.

The company called the adoption gains significant but did not treat them as settling the matter. In its words, "a looming question remains: will AI produce lasting advantages or incremental gains that plateau within a quarter?" The question names two possible outcomes: an advantage that endures, and a modest improvement that levels off within a single quarter.

The guide takes up a related problem. Among its topics is an explanation of why some AI deployments compound while others stall, together with advice on how to overcome what Anthropic calls the "agentic thinking divide."